Tomás runs the operations dashboard for an online retailer. It charts only token counts from Claude, and he wonders whether a response carries other labels he could use to group requests. In the Claude Messages API (`POST /v1/messages`), the `usage` object holds more than numbers: it also includes `inference_geo`, `service_tier` and `speed`.

In Anthropic's example HTTP 200 response from `claude-opus-5-5`, the three fields have these string values:

```json
"inference_geo": "global",
"service_tier": "standard",
"speed": "standard"
```

All three sit directly inside `usage`, beside `input_tokens` and `output_tokens`, rather than at the top level of the response. Tomás can read `usage.inference_geo`, `usage.service_tier` and `usage.speed` from each reply and save them as text columns. The values `"global"`, `"standard"` and `"standard"` belong to the example, so his dashboard should record what each response actually returns instead of hard-coding them.